**Q: A colleague told me I don't need a separate mailbox for each Zoom test user, because I can put a plus sign in the address. Is that a real recommendation?**

It is. The testing guide in the Zoom plugin for Claude, from Anthropic's knowledge-work-plugins repository, offers this as a tip for test users. It suggests email aliases that add a plus sign and a suffix to one address, such as `testuser+1@company.com` and `testuser+2@company.com`, which all route to one inbox.

The guide's own example of creating a test user through the Zoom API follows the tip: the `email` field in `user_info` is set to `'testuser+1@yourcompany.com'`, with the comment `// Use + alias`. Creating users that way requires an admin account.